The Claude Desktop `.msix` package for Windows is self-contained. Administrators who deploy it for Claude for Government have no separate runtimes or frameworks to put on devices beforehand. Git for Windows is its own consideration: Code sessions that use a Git worktree and hooks written for Bash need it, as does every Code session on Claude Desktop versions earlier than 2.9939.2.